A hardware retailer has thousands of product descriptions to refresh and would like some agents to draft while others check the drafts against spec sheets. The engineer fears two outcomes: agents clobbering each other's files, and a bill that balloons.

Claude Opus 5 addresses the first concern well. It coordinates teams of subagents, the helper agents that a lead agent hands work to, with effective writer-verifier patterns, in which one agent produces and another checks. Cases of agents overwriting each other's work are few, though not ruled out.

Cost needs action from the developer. Claude Opus 5 delegates more readily than prior models, and delegation multiplies cost and time when applied to small tasks. For a cost-sensitive workload like this one, cap delegation: set a deterministic limit on how many agents can be launched, or give explicit guidance on which scenarios warrant delegating.